**I assumed the log uses leaf version 0x02 only for events that have a user profile, and that old leaves get migrated on a format change. Is that right?**

Both assumptions are wrong for the Access Transparency transparency log (beta, Claude Compliance API). The version is not chosen event by event. After your organization's log begins writing a version, each new leaf uses that version until the log moves to the next one. An event with no `user_profile_id`, appended while the log is writing `0x02`, still gets a `0x02` leaf.

There is also no migration. A written leaf never changes and never re-hashes, so it holds its original version permanently. As a result, a single log can contain leaves of several versions, such as older `0x01` leaves followed by newer `0x02` leaves.